Why does a single weather-dependent question produce two API requests in your logs? Claude returns only the next message of whatever conversation it receives. The first message back is the call to the weather tool, and the answer arrives only after a second request. Your program constructs that follow-up out of the response it already got. This one-message-per-request behavior is how the Claude Messages API operates when Claude calls a tool.